# Folding the iPhone Duo in the Claude Code Desktop simulator pane

Claude Code Desktop for macOS includes an iOS Simulator pane, currently in public beta, that shows an app running on a simulated device beside the conversation. It is offered on Pro, Max, Ultra, Team, and Enterprise plans, but not to Enterprise organizations with a HIPAA configuration enabled or to users of a third-party provider. With Claude Desktop v4.29.0 or later and Xcode 27.1 or later with its iOS simulator runtime, the pane can run an iPhone Duo simulator. A *pose* is one of that device's three named fold positions: closed, half open, and open.

There are two ways to change the pose. The manual way uses the three pose buttons beside the rotate button. Holding the pointer over a button reveals its name, **Closed**, **Half open**, or **Open**, and clicking it folds the device. Angles between the named poses come from a slider: move the pointer over the pose buttons, and the slider appears above them, ready to drag.

The second way is to ask Claude. A request can name any of the three poses, or it can give a half-open hinge angle anywhere from 1 to 179 degrees, such as "fold the iPhone Duo to 120 degrees."

Layout checks on this device can begin with a question. Claude may ask whether to export Xcode's agent skills to your personal skills folder. Xcode ships these skills to guide coding agents, and one of them covers preparing an app's layout for the iPhone Duo. The export reaches beyond the current app: after the skills land in the personal skills folder, Claude Code loads them in your other projects as well.